A more capable Claude model tends to help most on longer projects and on work where the correct output is less clear. Length here means how long the work would take without AI. Those two questions give an early sense of which model fits, but they aren't the only factors. The stakes of the work, how easily the user could verify it, and how quickly a response is needed also matter.